Claude Platform's "Model IDs and versioning" page explains how model IDs, aliases, and pinned snapshots work. A model ID is the identifier for a model on a given platform: Claude Sonnet 5 is `claude-sonnet-5` on the Claude API and `anthropic.claude-sonnet-5` on Amazon Bedrock. A developer who needs to understand such identifiers, along with aliases and pinned snapshots, can read the page at https://platform.claude.com/docs/en/about-claude/models/model-ids-and-versions.